A math department head wants the same triangle diagram on the student worksheet and in the teacher plan, and she needs it to survive when the plan is saved as a Word file.

Anthropic's `k12-lesson-differentiation` skill uses a different format for each destination. On a Design artboard, the fixed page of a worksheet, the figure goes in as an `<svg>` element. A Claude Doc, which holds the teacher plan when Claude Docs functionality is available, takes an uploaded picture and not pasted SVG. According to the skill, an uploaded SVG drops out of the Doc's Word and PDF exports, so Claude is told to save a PNG for a Doc. With matplotlib, one figure yields both files:

```python
fig.savefig("figure.svg")
fig.savefig("figure.png")
```

The SVG goes on the worksheet artboard, and the PNG is uploaded to the plan.